Leaving design systems out of a Claude Desktop on third-party (3P) configuration doesn't disable them. A design system gives Claude brand and style templates for the designs and slide decks it makes, and the feature is on when the configuration says nothing about it. Design and Slides themselves are the opposite, since they are off by default. To switch design systems off, an administrator has to write `artifactsDesignSystemsEnabled` into the configuration and set it to `false`, which needs Claude Desktop 19.9903.0 or later.